**Q: When the server cert on our Claude Enterprise MCP tunnel gets renewed, do I need to supply a token and bounce the proxy? We use the setup token option.**

Neither step is needed. On MCP tunnel installs that use a setup token or your own certificate authority (CA), a renewal runs daily. Once the server certificate has 30 days or less remaining, the renewal signs a new one with the install's CA. It uses no token, makes no API call, and that install's proxy needs no restart.

Your task is verification: check each install of the tunnel stack to confirm that renewal works. The exception is the **Your own server certificate** option, used by every `kubectl apply` install, where you renew the certificate yourself.